**Q: Is there a way to reload plugins mid-conversation only if it won't invalidate the prompt cache? Using the TypeScript Agent SDK.**

Pass the `holdOnCacheImpact` option:

```typescript
// q is the Query object that query() returned
const result = await q.reloadPlugins({ holdOnCacheImpact: true });
```

With it, a reload that would invalidate the conversation's prompt cache is held instead of applied. Claude Code runs the same check that the interactive `/reload-plugins` command makes before warning about the cache cost, and `result.held` tells you the outcome.

The option requires Agent SDK v0.3.268 or later. Watch the executable too: a Claude Code binary older than v2.1.268, such as one you point `pathToClaudeCodeExecutable` at, ignores the option and applies the reload.